The architecture sketch for a film festival's scheduling agent has it running on Claude Models on Google Cloud (Anthropic managed), as a Claude Managed Agents session whose fast model occasionally asks a stronger one how to untangle screening conflicts.

The consultation part is the advisor tool, in which an executor model gets guidance from an advisor model mid-generation. On Claude Models on Google Cloud (Anthropic managed), it is offered through the Messages API, in beta. No Managed Agents availability is listed for the advisor on that platform.

To stay on Google Cloud, the developer redraws the sketch around Messages API requests: each sends the beta header `advisor-tool-2026-03-01` and includes a tool of type `advisor_20260301` in `tools`. The Managed Agents form, which sets `advisor` in the agent's `multiagent` block, is listed in beta for the Claude API and Claude Platform on AWS.